Removing a credential from a Claude Tag Bundle happens in one of two places. Most credentials go away with a delete request to the Claude Tag API that names the credential's ID; that API is a beta for Claude Enterprise organizations only. The rest must be deleted in claude.ai. These are read-only credentials, marked by `read_only` set to `true` (`readOnly` in Java and PHP, `ReadOnly` in C# and Go).